**Working out how long a captured message is stored**

Two questions about the Claude Enterprise organization that ran a session on a user's machine give the storage time. First, is HIPAA readiness enabled? If so, content is kept 30 days from capture, or less when the custom conversation retention period is shorter, and the 6-year default is off. If not, has a finite custom period been set for chats or for all data? That period then governs, longer or shorter than 6 years. Otherwise the Compliance API's default retention for local session content, 6 years from capture, holds.